**Reading tickets in Zoom Events**

To fetch one ticket or list tickets in Zoom Events, an app calls the Get a ticket and List tickets APIs. The classic OAuth scopes reference in the partner-built Zoom plugin for Claude places this pair under two permissions and lists nothing else under either. They are `zoom_events_tickets:read` ("View event tickets and event ticket details") and its admin counterpart `zoom_events_tickets:read:admin` ("View event tickets information").